**If I delete a chat through the Compliance API, its messages and files go with it, and there's no getting them back. Correct?**

Correct on both points. The Delete chat endpoint in Anthropic's Compliance API is:

```
DELETE /v1/compliance/apps/chats/{claude_chat_id}
```

Here `{claude_chat_id}` stands for the ID of the Claude chat to remove. The call permanently deletes that chat along with all of the messages and files associated with it. Anthropic's API reference describes it as "a destructive operation that cannot be undone," so check the ID before you send the request.